**My pagination loop for List Plugins stops as soon as a page comes back short or empty. That's the usual signal for the end, isn't it?**

On this endpoint it isn't, and that loop can miss Plugins. A response from `GET /v1/organizations/plugins` (Plugins API, Claude Enterprise organizations without HIPAA readiness enabled) has two fields: `data`, an array of Plugins, and `next_page`, a string or null. While `next_page` is set, a page may contain fewer Plugins than the `limit` page size, or none at all.

Stop only when `next_page` is null. Until then, pass its value as the `page` query parameter, which allows at most 2048 characters:

```
GET /v1/organizations/plugins?page=page_MjAyNi0wOS0xNlQxNDowNTowOVo
```